Availability, network status, and benefits all need to be checked with the provider and the insurer before relying on a doctor found through a Claude plugin search. The reason is that Vital Care Finder, the plugin that finds and compares US doctors by specialty, need, location, and insurance plan, neither schedules appointments nor guarantees that insurance will cover the care. Its marketplace listing tells users to make those confirmations themselves.